**Path to an attached memory store inside a self-hosted sandbox?**

Look under `/mnt/memory/<store>/`. In a self-hosted sandbox for Claude Managed Agents (beta), every memory store attached to the session gets a local copy, and each store has its own directory. An example path is `/mnt/memory/user-preferences/`.

You don't have to build the path yourself, because the API returns it in full on the session's memory store resource. The field name depends on the SDK language:

| Language | Field |
| --- | --- |
| Java, PHP | `mountPath` |
| C#, Go | `MountPath` |
| API and other languages | `mount_path` |